**The menu button already knows**

A gardening app on the Claude API offers two buttons, "quick question" and "plan my whole season", plus a free-text chat. The developer wants more thinking only on demanding messages and has started sketching a second model call to grade every message first.

With per-message effort, which varies Claude's effort between user turns and keeps the cached prefix where it is accepted, something has to decide which turns are hard. When the application knows the task type, that can be the signal, so the two buttons need no grading call.

The free-text chat gives no task type, and there a classifier can decide. Its own cost counts against the saving, and so do its mistakes when it misjudges a turn. The developer should validate the whole arrangement on the eval, classifier included, as with any other tradeoff of capability for cost.